# Deciding between lower effort and thinking: a Claude Code guide

Claude Code lets you set an effort level and lets you turn extended thinking off. A model can refuse the two together when effort is above `high`, and the API rejects the request:

```text
API Error: Effort 'xhigh' isn't available with thinking turned off on this model · run /effort high to continue, or turn thinking back on (unset MAX_THINKING_TOKENS=0)
```

**If you want thinking to stay off,** drop effort to `high` or lower. The text after the `·` names the control that fits your session. The form above points to `/effort high`. A non-interactive session says `use --effort high (or the effortLevel setting)`. A session that the Claude Desktop app runs says `you can lower effort to High`.

**If you want the higher effort level,** restore thinking. Unset `MAX_THINKING_TOKENS` where it was set to 0, or delete `"alwaysThinkingEnabled": false` from your settings.

**If you see different wording,** your version is older. Before v2.1.242, Claude Code passed along the API's text: `API Error: 400 output_config.effort 'xhigh' is not supported when thinking is disabled on this model. Use effort 'high' or below, or enable thinking.` The same two remedies apply.

**If you use Opus 5,** the version decides what happens. Before v2.1.251, Claude Code forwarded whichever effort level you had set, so with thinking off Opus 5 refused every request above `high`. Current versions substitute effort `high` for models that Claude Code knows reject the combination, and Opus 5 is one of them.